Mei keeps a separate Claude Code config folder for client work and points to it with the `CLAUDE_CONFIG_DIR` environment variable. After an update, Claude ignored the personal coding preferences that she had written under `~/.claude`, although the files were still there.

A breaking change in Claude Code 2.1.347 (December 14, 2026) explains it: when `CLAUDE_CONFIG_DIR` is set, `~/.claude` instructions stop loading. Mei needs two steps to keep them. First, she adds this line to the `CLAUDE.md` file in the directory that the variable names:

```
@~/.claude/CLAUDE.md
```

Second, she links that directory's `rules` to `~/.claude/rules`. If she would like her client setup to stay free of her personal instructions, she can skip both steps and leave the new behavior as it is.